One call, wait, save, next call: that loop is how a recipe site writes wine-pairing notes for its whole archive. Nobody needs the notes the moment they are requested, and the developer would prefer to hand over the entire pile and collect the answers later.

Batch processing on Claude Platform, also called Message Batches, fits this. It accepts many Messages API requests, runs them asynchronously and returns one result per request. Once the batch has ended, the Python SDK reads those results in a loop:

```python
client = anthropic.Anthropic()
batch_id = os.environ["MESSAGE_BATCH_ID"]

for entry in client.messages.batches.results(batch_id):
    print(entry.custom_id, entry.result.type)
```

Each entry's `custom_id` ties it back to a recipe, since results leave out the original request. A type of `succeeded` also covers requests that a safety classifier declined, so the site should check for the stop reason `refusal` before storing a note.